The first-party Claude API is the RESTful API at `https://api.anthropic.com` through which a developer's code uses Claude models and Claude Managed Agents. It provides direct access to the latest models and features, and Anthropic handles both billing and support. Of the two ways to reach Claude, the other being cloud platform APIs, the first-party Claude API is the best fit for new integrations, for full feature access, and for teams that want a direct relationship with Anthropic.